**`http.fetch` hooks and Claude Code's own model requests**

An `http.fetch` hook in a Claude Code mod (a plugin that runs code) can also catch Claude Code's own model requests, and denying them makes them fail with a 403. To let them through, return `next(e)` when `next.origin.plugin` is `engine` and `next.origin.tier` is `core`. Any `.catch` handler on the hook must do the same. In JavaScript:

```javascript
on('http.fetch', async ($, e, next) => {
  if (next.origin.plugin === 'engine' && next.origin.tier === 'core') return next(e)
  return { deny: 'your reason' }
})
```